After a packaging machine fails without warning, a plant manager asks why nobody saw it coming. The line runs on one supplier's closed control software, and its data never reaches the company's planning tools.

Anthropic's Code Modernization Playbook describes this pattern in manufacturing. It says proprietary automation code creates vendor lock-in that prevents Industry 4.0 adoption and smart factory initiatives. Legacy systems designed for isolated production lines cannot integrate with modern enterprise planning and optimization tools that could reduce waste and improve efficiency. The surprise breakdown relates to a third limit: according to the playbook, the inability to collect and analyze real-time production data keeps manufacturers from implementing predictive maintenance, which could prevent costly downtime.